A drone-survey startup prototyped its flight-log parser directly against Anthropic's API. Production will run on Amazon's cloud, and the team has not settled which of the routes to Claude there it will take. The lead engineer asks whether getting fixed fields out of pilots' notes narrows the choice.

The parser relies on structured outputs, which make Claude's response follow a JSON schema sent with the request, turning unstructured text into fields that code can read. The feature has stable status on the Claude API, where the prototype lives. It is equally stable on three Amazon-side options: Claude Platform on AWS, Amazon Bedrock, and Amazon Bedrock (bedrock-runtime). Availability of structured outputs therefore does not separate these options. The team still needs a supported model, such as `claude-opus-5-6`, `claude-sonnet-5-6` or `claude-haiku-5-5`.